**Q: I've done cold calls for years, but I'd like to know how Common Room's compose-outreach skill divides one up. What goes in each part of its call script?**

The formats guide in the Common Room plugin's compose-outreach skill gives each of the three parts one job. In the Opening, the caller states their name and company and then references the specific hook immediately, the hook being the particular thing about the prospect that prompted the call. In the Value Bridge, the caller explains why this is worth the prospect's time *right now*, tied to a concrete outcome. The Ask is single, specific and low-friction. The guide's example is "Do you have 15 minutes to explore if that's relevant?"